**Controlling whether memory content is returned**

Retrieving a memory or a memory version (one recorded change to a memory) and listing, creating, or updating them start from different defaults in the Claude API's beta memory store endpoints. Retrieval defaults to the `full` setting; listing, creating, and updating default to `basic`. That setting governs whether the returned `memory` or `memory_version` includes its `content` field. To choose it yourself, pass the optional query parameter `view`, whose type is `BetaManagedAgentsMemoryView`.